`com.anthropic.core.JsonField` represents a response property's raw JSON value in the Anthropic Java SDK and offers a check for each state. `isMissing()` covers a property absent from the JSON response, and `isNull()` covers one set to literal null. For anything else, `asString()` returns an `Optional<String>` showing whether the value was provided as a string. Other methods include `asNumber()` and `asBoolean()`.

```java
// client: AnthropicClient, params: MessageCreateParams
JsonField<String> id = client.messages().create(params)._id();

if (id.isMissing()) {
    // Absent from the JSON response
} else if (id.isNull()) {
    // Set to literal null
} else {
    Optional<String> jsonString = id.asString();
}
```